**Process Street integration: six stated abilities**

The Process Street integration for Claude is described in its marketplace listing as supporting six activities. Three of them read information: retrieving workflow details, inspecting run history and checking task status. The other three make changes: updating form fields, triggering new runs and completing tasks. These abilities are the listing's own account of what a user can do with Process Street data after adding the integration to Claude.